The integration-management skill in the corporate-legal plugin of Anthropic's claude-for-legal repository tells Claude how to record what a purchase agreement (PA) requires. For each consent in the PA's Required Consents schedule, Claude notes the counterparty name, contract type and contractual deadline, with these fields in the consent entry:

```yaml
required_consent: true
pa_deadline: "[YYYY-MM-DD]"
```

Each post-closing obligation becomes a workplan item, assigned to the phase that fits its deadline and tagged `pa-obligation` in `deadline_basis`.